What will the candidate actually read above the letter? That is Ingrid's question as she prepares to hire a bookkeeper for her furniture workshop, and she does not want the note to feel cold.

The job-post-builder skill in Anthropic's Small Business plugin specifies both the subject and the message for the DocuSign envelope that carries the offer letter. Claude is told to set the subject line in this form, with the role and company filled in:

```
Offer of Employment — [Role Title] at [Company Name]
```

The message is a warm two-liner that addresses the candidate by first name. It says that the company is pleased to extend the offer, asks the candidate to review and sign when they can, and welcomes questions. The envelope is then saved as a draft, and it is not sent until Ingrid explicitly confirms her review.